**Connect timeout versus read timeout on a customer token refresh: does the difference matter?**

It decides whether you can resend. For Claude Platform OAuth Linked billing (beta), a refresh that never reached `auth.claude.com`, a connect timeout included, never delivered the refresh token, so you can send it again later. A read timeout means the request went out and no answer came in time. That refresh might still be running, so don't send the token again: stop refreshing that customer and link them again.

Set the two limits separately. Anthropic's Python refresh sample allows 2 seconds to connect and 10 seconds for an answer:

```python
import httpx2  # comes with the Anthropic SDK

REQUEST_TIMEOUT = httpx2.Timeout(10, connect=2)
```